**Q: I've already created my tool runner and only now realized I need a way to cancel it, and maybe change headers too. Is it too late?**

No. In the Anthropic TypeScript SDK, `BetaToolRunner.setRequestOptions()` updates request options, such as headers or an abort signal, on the beta tool runner. The update applies to future API calls and tool executions. You can pass an options object directly, or a mutator function that receives the previous options so you can preserve them:

```ts
const controller = new AbortController();

// Direct options update
runner.setRequestOptions({ signal: controller.signal });

// Mutator function that keeps existing options
runner.setRequestOptions((prev) => ({
  ...prev,
  signal: controller.signal,
}));
```

Choose the mutator form when earlier options need to stay in place.